**Claude Tag routines created inside a thread**

A Claude Tag routine (a job Claude runs on a schedule) that you set up from inside a Slack thread usually reports back in that thread on each run. To keep its results there, ask Claude to report back in the thread when you create it. Should the results begin posting at the channel's top level instead, disable the routine and set it up again from the thread you want.